**Q: Ouch. After fixing the grader in my Claude app's eval and re-scoring the stored outputs, my "winning" version is no longer on top. Can I just continue from whichever version leads now?**

Treat this result as evidence that the earlier hill-climbing rounds were tuned to the wrong signal. The same conclusion applies if the ranking stayed put but the best version's lead over baseline, your starting version, collapsed to noise. In either case, build a before/after table of old and new grades so the shift is visible to whoever owns the decision. Then propose restarting the loop from baseline, since the changes you kept along the way were chosen using grades from the faulty grader.